A product lead looks at the long list of Microsoft library files going into her installer and asks whether customers could simply install them on their own. Her product embeds meetings through the Zoom Windows Meeting SDK, which needs the Visual C++ (VC++) runtime libraries on the user's machine.

That route exists. The Zoom plugin's deployment guide, in Anthropic's knowledge-work-plugins GitHub repository, says that instead of bundling the DLLs, a developer can require users to install the Microsoft Visual C++ 2019 Redistributable. It points to Microsoft's download page at https://docs.microsoft.com/en-us/cpp/windows/latest-supported-vc-redist.

The guide, based on SDK v6.7.2.26830, adds a caveat: "bundling the DLLs gives you more control and ensures compatibility." If she chooses bundling, her team copies the runtime DLLs that match the app's architecture, whether x64, x86 or ARM64.